**Error handling in a plugin publishing script**

Code that branches on `error_code` finds nothing to match when a plugin or version upload breaks an upload requirement, so the script should surface the `message` text and expect that it may be incomplete. The refused upload leaves no stored plugin or version behind. Oversized requests look different: a body above 200 MB produces `413` and `request_too_large`. Even a package that obeys every documented rule can be turned away by other server checks. The ordinary refusal in the Claude Enterprise Plugins API is a `400`.